**I just cloned anthropics/anthropic-sdk-go and want to start hacking on it. What do I run first?**

Run two scripts from the repository, `./scripts/bootstrap` first and `./scripts/lint` second:

```sh
$ ./scripts/bootstrap
$ ./scripts/lint
```

According to the repository's CONTRIBUTING.md, these commands install all the required dependencies and build the Anthropic SDK for Go, so they are the setup step for a development environment. The guide also says that you can install Go manually, following the instructions at go.dev/doc/install. If you take that path, the version it names is Go 1.25+.